Before each release, someone at a car-rental firm role-plays angry customers against its booking agent by hand, then nobody watches the agent once it is live. The agent runs on Claude Managed Agents through the Claude API.

OpenTelemetry tracing can send the agent's sessions to an outside platform. Among Anthropic's partners, Raindrop is the one described as offering agent monitoring and simulations, which matches both gaps. LangSmith, also a partner, is an agent engineering platform. Traces reach either one over the OpenTelemetry Protocol (OTLP).

Managed Agents turns appear only with API tracing, so an Admin adds the destination in the Claude Console or with the Admin API. Selecting a partner as the **Provider** makes the Console set a content limit that the platform accepts. Besides the Claude API, API tracing supports Claude Platform on AWS and Claude Models on Google Cloud (Anthropic managed).